**Swapped my API key for an ant token, kept the header. OK?**

*Old curl snippet for the Claude API sends `x-api-key`. I replaced the value with the output of `ant auth print-credentials --access-token`. Fine?*

That's the wrong place for it. The `x-api-key` header is only for API keys, and what the `ant` CLI printed is an access token from your `ant auth login` credentials, a different kind of credential. Changing the value isn't enough; the header has to change too. Delete the `x-api-key` line and send the token as a bearer token in `Authorization`:

```bash
-H "Authorization: Bearer $(ant auth print-credentials --access-token)"
```

If you go back to authenticating with an API key later, `x-api-key` is where that key goes.